**Approving Claude Code tool calls from a chat app**

To answer Claude Code's tool approval prompts from a phone, a two-way chat bridge built as a channel (research preview; Team and Enterprise organizations have to turn channels on) must do three jobs. It tells Claude Code to forward prompts by listing `claude/channel/permission: {}` in the `experimental` capabilities of its MCP `Server` constructor. It catches `notifications/claude/channel/permission_request` and posts the prompt through the chat platform's API. It spots `yes <id>` or `no <id>` in incoming messages and emits `notifications/claude/channel/permission` rather than passing the text to Claude. Together these make up permission relay, which belongs only on channels that authenticate who is writing.